Building entire agents out of skills was not yet a big industry-wide practice, but it would become one, predicted an executive interviewed by Anthropic. Inside his own company the approach was already in use, although it still felt new, with a lot of the work going into more markdown- and resource-heavy agents. The company is Vercel, and the prediction came from Andrew Qu, its Chief of Software and the builder of the skills.sh registry.